**Q: So I deleted a session in Claude Code agent view, everything looked clean, and some time later the row was back. Did I delete it wrong?**

Probably not. One cause of returning rows was fixed in Claude Code v2.1.206. The supervisor, which starts and restarts the processes of background sessions, keeps its own session list, and a deleted row could reappear after a supervisor restart. In v2.1.206, deleting a session with `Ctrl+X` or `claude rm` began also clearing it from that list.

A different case was fixed in v2.1.216, where a deleted session whose worker process had died stopped reappearing on the next refresh. Agent view (`claude agents`) is in research preview, and its keyboard shortcuts may change.